**Questions from a team pinned to an older Claude SDK**

The team wants dynamic workflows in Claude Managed Agents (beta), the feature that lets an agent plan a many-piece job and run it across other agents. Their installed SDK predates it.

*How do we tell whether our release supports it?*
Look for `BetaManagedAgentsMultiagent20261001Params`, the type for the `multiagent_20261001` block in the Python and TypeScript SDKs. The release that adds dynamic workflows includes it, together with types covering all `workflow_run.*` events. A Python project needs 1.13.0 or later.

*What should we do if the types are missing?*
Upgrade the SDK. That is the first choice, and it lets the code use the SDK's own types for both the configuration and the events.

*Could we cast the block, or suppress the type error?*
Avoid both. Casting the `multiagent_20261001` block, casting the `workflow_run.*` events and silencing the type checker are all ways of forcing an older SDK to accept something it has no types for.

*We can't upgrade this quarter. Is there another route?*
Build the request with cURL or the `ant` CLI, and leave a note in the project to upgrade. The same route applies when no release has the types yet.

*If we use `ant apply`, where does the setting go?*
It goes in the YAML frontmatter of the agent file, in the same form as in the API request. The request form is:

```json
{"multiagent": {"type": "multiagent_20261001", "workflows": {"type": "enabled"}}}
```

The matching frontmatter entry is:

```yaml
multiagent:
  type: multiagent_20261001
  workflows:
    type: enabled
```